`ReadOnly` is an example custom agent for Claude Code, stored in `.claude/agents/ReadOnly.md`. The file opens with frontmatter, a block of settings between two `---` lines, which gives the agent's name, description, color and tools. The `tools: Read` line restricts it to the Read tool only. The prompt body comes after the frontmatter.

```
---
name: ReadOnly
description: Read-only agent restricted to the Read tool only
color: blue
tools: Read
---

You are a read-only agent that cannot edit files or run bash.
```